**Supporting files in an MCP extension repository**

Supporting files, such as schemas, SDK packages and examples, are not tied to the stage directories of a Model Context Protocol (MCP) extension repository. SEP-3392 (Extension Lifecycle, created 2026-09-25) requires the specification itself to be at `specification/<stage>/<name>`, but says that supporting files MAY live elsewhere in the repository. When such a file belongs to a single extension, it SHOULD say which extension that is.